`/vendor-review`, like any plugin skill in Claude Cowork, is a starting point. A few minutes of conversation customizes it with your practices, or you can save the task as a skill of your own:

```
Make what we've done in this task so far into a skill, or edit the /vendor-review skill with my feedback.
```

The customized skill carries your standard fallback positions, your redline format, and what your Legal team will and won't accept. Sharing it with teammates gives every category owner the same renewal prep.